**Remote "approve it" shows up as chat and nothing is approved**

When someone answers a relayed tool approval with `approve it` or a bare `yes`, Claude receives the words as an ordinary message while the dialog in the Claude Code terminal keeps waiting. The channel server's verdict regex expects a yes or no followed by the five-letter request ID, and these replies lack that shape. The cause is a format mismatch in the channel's inbound handler. Permission relay is part of channels, a research preview feature that Team and Enterprise organizations have to enable.